**Claude Sonnet 5.6: thinking is always on**

Claude Sonnet 5.6, which developers call through the API with the model ID `claude-sonnet-5-6`, always has thinking on. Thinking is the reasoning that the model does before it answers, and on this model it cannot be turned off. Anthropic announced the behavior in a changelog entry dated December 21, 2026, and described it as a breaking change from Claude Sonnet 5.5. The entry tells developers to update any requests that skip up-front thinking before they switch to the newer model.